**Porting checklist: moving a merchant agent between runtimes**

A marketplace forked Claude for commerce from github.com/anthropics/commerce-agents, prototyped the merchant agent for its sellers on the Claude Agent SDK, and now plans to run it on Claude Managed Agents. The repository holds a working implementation of both the merchant agent and the customer-facing shopping agent on three runtimes, so the team has a reference for the destination.

**Check 1: the approval mechanism changes.** Changes proposed by the merchant agent are staged and take effect only once a person approves them outside the conversation. Each runtime collects that approval differently.

| Runtime | How a person approves |
| --- | --- |
| Messages API | Button in the merchant portal |
| Claude Agent SDK | Confirmation prompt in the console |
| Claude Managed Agents | Always-ask permission policy on the apply tool |

For this move, confirm that the apply tool has the always-ask policy. On all three runtimes, a seller who types "approved" in chat has approved nothing.

**Check 2: exercise each kind of work after the move.**

- Request the daily digest and look for low stock, slow movers, and order exceptions.
- Supply product material and ask for improved listing content or a catalog data fix.
- Ask for a price change or promotion, and confirm that it respects the store's guardrails and shows a margin preview.
- Ask for a campaign draft with audiences, placements, and budget.

**Check 3: use what the repository provides.** It contains setup instructions, safety documentation, runnable examples for retail, travel, telecom, and entertainment, and a Claude Code plugin that scaffolds the design against your own systems.

**Check 4: plan ownership.** The open-source blueprint is a reference implementation for forking and adapting. It is not a supported product or a hosted service.